The Claude Plugins API, which includes the Set Plugin Installation Setting endpoint (`POST /v1/organizations/plugins/{plugin_id}/installation_settings/{target}`), is available to Claude Enterprise organizations only. Two kinds of organization cannot use it: Claude Platform organizations, also called Claude Console organizations, and organizations that have HIPAA readiness enabled. The endpoint writes the installation setting of an organization-owned Plugin for the whole organization or for one RBAC Group.